Reviewing a plugin's upload history in a Claude Enterprise organization takes read access only: an Enterprise Admin API key holding `read:plugins`. The history comes back newest first, sorted on `created_at`, and its top entry is the same version found in the plugin's `latest_version_id` field. A request can set `limit` as low as 1 or as high as 1,000. The Plugins API endpoint for this is `GET /v1/organizations/plugins/{plugin_id}/versions`.